Lawyers will sort and filter a review grid, which is why Claude is told to keep data-region cells unmerged in the tabular-review skill's workbook. Trust in the file depends on self-documentation, so the `_schema` sheet (column definitions) and `_summary` sheet (counts and reminders) always accompany the table. A long quote is wrapped or placed whole in the cell comment rather than cut short. All three rules come from Anthropic's Excel Output Spec in the corporate-legal plugin.